Amara is writing a Claude Code mod whose behavior should depend on settings her team serves over the network. She needs to ask the server first and only then decide which hooks to set up. She also wants to know where stop requests come from.

Claude Code 2.1.335 covers both needs. Mods can now call `on()` inside their `session.start` hook. That means her mod can make a fetch or an MCP call when the session starts and register hooks according to the answer.

For the second need, the release added two fields to the `session.stop` mod event: `source` and `via`. Together they say who sent the Stop and how it arrived. Amara's mod can read those fields when it handles `session.stop` and record the origin of each Stop.